`guest_policy` is an example of a Claude Tag setting that is an object in the Claude Tag API (beta, Claude Enterprise organizations only) but takes a different form in Terraform. Check how such settings are written before adding them to a resource. The Terraform Registry lists each resource's arguments and attributes for the `anthropics/anthropic` provider at https://registry.terraform.io/providers/anthropics/anthropic/latest/docs.